**How to read a long receipt with Claude's Messages API in Python**

A really large image, such as a photo of a long receipt, does not have to be sent whole. Claude can accept several images in one prompt and reason over them together, so you can cut the picture into chunks. These steps follow the Claude Cookbook vision notebook of May 8, 2024, whose code uses the Anthropic Python SDK and the model `claude-opus-5-5`.

1. Split the receipt into pieces. This example uses two PNG files.
2. Base64-encode each piece, which turns the file's bytes into a text string.
3. Wrap each string in its own `image` content block. The block's `source` has `type` set to `base64`, a `media_type` of `image/png`, and the string in `data`.
4. Put all the image blocks in the `content` list of one `user` message, and add the `text` block with your request after them.
5. Call `client.messages.create` with the model, `max_tokens=2048` and the message list.

```python
import base64
from anthropic import Anthropic

client = Anthropic()
MODEL_NAME = "claude-opus-5-5"

def image_block(path):
    with open(path, "rb") as f:
        data = base64.b64encode(f.read()).decode("utf-8")
    return {"type": "image", "source": {"type": "base64", "media_type": "image/png", "data": data}}

message_list = [{
    "role": "user",
    "content": [
        image_block("receipt1.png"),
        image_block("receipt2.png"),
        {"type": "text", "text": "Output the name of the restaurant and the total."},
    ],
}]
response = client.messages.create(model=MODEL_NAME, max_tokens=2048, messages=message_list)
print("".join(b.text for b in response.content if b.type == "text"))
```

The last line selects text blocks by type, because the response may lead with a thinking block. In the notebook's recorded output, Claude gave both values from the two-part receipt in one reply: The Breakfast Club, and a total of $78.86.